**Logging why a streamed message finished**

*Our logs store the message object from the first event of each Claude Messages API stream, and the reason-for-ending column is null on every row. Does streaming not report it?*

It does, but near the end. In `message_start`, `stop_reason` is `null`. The actual value comes in the `message_delta` event just ahead of `message_stop`. An example stream where `claude-opus-5` calls a `get_weather` tool reports:

```sse
event: message_delta
data: {"type":"message_delta","delta":{"stop_reason":"tool_use","stop_sequence":null},"usage":{"output_tokens":89}}
```

In another example, `claude-opus-5-6` thinks, answers in text, and finishes with `end_turn` in the same spot. Record `delta.stop_reason` from that late event. The value also gates tool execution: run tool calls only when it is `tool_use`.